**Someone at a meetup said typing "ultrathink" into Claude Code was a real thing and not a joke. Where does that come from?**

It was a real feature, introduced in Claude Code 0.2.44 on April 2, 2025. That release let users ask Claude to make a plan with thinking mode simply by saying so in the prompt. Three phrasings were named: "think", "think harder" and "ultrathink".

Later releases refined the triggers. Version 0.2.102 (May 5, 2025) improved the reliability of thinking triggering, and version 1.0.8 (June 2, 2025) added support for triggering thinking in non-English languages.